A data scientist, Mei, has Claude Code run a setup script on her Mac. The script saves files into a folder under her home directory, outside the project. It worked for weeks, and after an update the write stopped succeeding.

Mei runs with the sandbox on, which limits where shell commands can write. Claude Code 2.1.326 (November 16, 2026) changed sandboxed commands on macOS, Linux and WSL so that they no longer write to some sensitive home folders by default. Her folder may be one of those.

The setting that fits is `sandbox.filesystem.allowWrite`, placed in user settings or in managed settings. Mei can allow the folder in her user settings, or an administrator can do so in managed settings. Only some of the sensitive folders can be allowed this way, so the setting may not reopen every one.